An archive digitizing wartime letters has outgrown its first script. Bulk transcription cleanup now runs as batches, and a planned research helper will use Managed Agents. The team's handling of declined requests was written for one call and one reply, and nobody has checked whether it carries over.

A refusal, a request that a Claude model declined, can also reach code that uses batches, threads, compaction or Managed Agents on Claude Platform. Anthropic documents how a refusal shows in each of these four, in its "Refusal responses" reference, alongside the fields of a refusal and when it arrives.

The archive's developers should list which of the four their product uses, read how a refusal appears in each, and add a check on every such path. Here that means one for the batch job and one for the Managed Agents helper, with threads and compaction reviewed the same way if they are adopted later.